Regulated customers in financial services, healthcare, and life sciences can run agents on Claude through Salesforce, and Anthropic's case study attributes that to where the traffic goes. It remains inside virtual private clouds that Salesforce manages, and Salesforce's existing security controls apply to it. This is how Claude is contained inside Salesforce's trust boundary.